Neither the prompt a developer sends nor the output Claude returns is stored when a prefix gets cached under zero data retention (ZDR) handling, subject to the restrictions on Covered Models. Memory holds something else for as long as the cache TTL (time to live) lasts: cryptographic hashes and KV (key-value) cache representations. Prompt deletion follows once the TTL expires. These terms describe prompt caching on `/v1/messages`.